**What does Anthropic actually suggest a trading desk use Claude for?**

Anthropic's guide "The AI Investment Firm" lists four main use cases for Claude in front-office trading and execution. The first is running traders' standard analyses inside a sandbox. The second is investigating execution problems, where an agent with read-only access looks into anomalies such as fills or latencies that seem wrong. The third is answering cross-asset questions, with prices pulled through market-data connectors. The fourth is parsing dealer runs, broker email and chat into structured quotes. Each has a different output: a notebook and charts, a ranked list of likely causes with a proposed fix, a written answer for the trader, and structured quote data.